**Q: I'd like a dashboard showing each subagent's activity live in a long Claude Managed Agents session. Possible? Anything that will bite me over time?**

It's possible. In the multiagent orchestration beta, every subagent (an agent your session's agent delegates to) works in a session thread of its own, and you can list and stream those threads. A thread stays available until you archive it, which lets the delegating agent send follow-up messages after a report.

Watch the cap in long sessions: at most 25 child threads can exist at a time, and idle threads that you haven't archived are part of that count. Advisor threads and the threads belonging to a workflow run are left out of the 25.